**`client.messages.create` with a PDF: message layout**

`client.messages.create` in the Anthropic Python SDK receives a PDF and the question about it in a single user message. Its `content` list has two entries, with the `document` block ahead of the `text` block, in line with the best practice of placing PDFs before text. Below, `pdf_data` is the base64-encoded file.

```python
import anthropic

client = anthropic.Anthropic()
message = client.messages.create(
    model="claude-opus-5-6",
    max_tokens=1024,
    messages=[
        {
            "role": "user",
            "content": [
                {
                    "type": "document",
                    "source": {
                        "type": "base64",
                        "media_type": "application/pdf",
                        "data": pdf_data,
                    },
                },
                {"type": "text", "text": "What are the key findings in this document?"},
            ],
        }
    ],
)
```